**Security Briefing: Isolation in the `diligence-grid` Agent**

**Threat.** The `diligence-grid` managed-agent template in Anthropic's anthropics/claude-for-legal repository reviews documents from a virtual data room. It treats all of them as untrusted input: contracts, board minutes, side letters and counterparty uploads. A contract uploaded by the counterparty can contain strings meant to manipulate the reviewer or the downstream toolchain.

**Design.** The README describes four-tier isolation that keeps the Write hand and the MCP hand away from the documents.

| Tier | Touches untrusted documents | Tools | Connectors |
|---|---|---|---|
| `doc-reader` | Yes, read-only | `Read`, `Grep` | Box, Google Drive, iManage (read) |
| `extractor` | Yes, read-only | `Read`, `Grep` | None |
| `normalizer` / orchestrator | No | `Read`, `Grep`, `Glob`, `Agent` | None, except optional read-only Definely |
| `grid-writer` | No | `Read`, `Write` | None |

The two tiers that handle documents return length-capped, schema-validated JSON, so the orchestrator and `normalizer` see only structured data.

**Outputs.** `grid-writer`, the holder of `Write`, produces three files: `./out/diligence-grid-<date>.csv`, `./out/diligence-grid-<date>_sources.csv` and `./out/diligence-grid-<date>-summary.md`. Teams move them to a deal folder, Google Drive, an iManage workspace or a Box folder through their own deploy pipeline. The README says not to give `grid-writer` an MCP for uploading, because a handoff to the team's upload step is cleaner and keeps the Write tier isolated.

**Notifications.** Reports are files, and the agent never posts to Slack itself. It issues a `handoff_request` that tells the orchestrator which channel to use, with the deal channel set in the House style section of the deploying team's `CLAUDE.md`.

**Team configuration.** Watch mode, which monitors new uploads, takes its request-list categories from the team's corporate-legal `CLAUDE.md`; `/corporate-legal:cold-start-interview` should be re-run before live use. The work-product header comes from `## Outputs`, varies between lawyer and non-lawyer reviewers, and needs the legal team's confirmation.